Order of execution is fixed when one group of parallel calls on the Claude API spans both sides. The application's tool, for instance a `run_command` that executes `uname -a`, goes first, and the API responds at once without performing the Anthropic-run call beside it, such as `web_fetch`. Sending the `tool_result` blocks in the following request triggers that postponed call. This is the behavior of a turn that mixes server tools and client tools.